**A new project needs its own key: can a script issue it?**

A platform team sets up a workspace for a new project by script and wants the same script to produce an API key for it. That last step can't be automated with the Admin API, Claude Platform's programmatic interface for organization management, because it has no ability to create API keys. Someone has to create the key in the Claude Console. Once the key exists, the Admin API can read it, rename it and change its status.